**Maximum-number-of-tunnels message: same fix as the limit of 10**

**This organization already has the maximum number of tunnels it may create** is a message that claude.ai shows to an Owner in Claude Enterprise. It is handled exactly like "Limit of 10 tunnels reached". Either remove an MCP tunnel that you don't use, or ask your Anthropic account team about the limit. Removal archives the tunnel and can't be reversed, so do it with the person who runs that tunnel's stack.